A furniture-assembly help app is joining its parent company on Azure, and its developer is unsure whether to paste a whole address or a short name into the settings of the self-hosted Claude Managed Agents server. She also can't find a line for a secret.

The short name is the right one. To send model calls to Microsoft Foundry, set `inference.provider` to `foundry` and give `inference.foundry.resource` the name of the Foundry resource, which is the part of the hostname that replaces `<resource>` in `<resource>.services.ai.azure.com`:

```yaml
inference:
  provider: foundry
  foundry:
    resource: my-resource
```

The block has no secret because the server takes the credential from its environment. It is one of two kinds: a Foundry API key, set in `ANTHROPIC_FOUNDRY_API_KEY`, or Microsoft Entra ID, which the server uses when that variable is unset.